# Design note: decomposing a claims agent across Haiku and Sonnet

**Problem.** An auto claims agent on the Claude API does work of uneven difficulty. A single model tier either charges too much for the easy work or falls short on the hard work. Moving the whole job to the cheapest tier did not succeed in the Claude Cookbook cost optimization guide (August 9, 2026): Haiku cost about $0.02 per task on a ten-claim eval but scored 7/10 and 4/10, a 55% pass rate that was far below the 10/10 bar.

**Options.** Two routing patterns fit spiky workloads. The advisor tool keeps a stronger model on call for a cheaper driver model. Task decomposition splits the job and gives each piece to the cheapest model able to do it. This note covers decomposition.

**Assignment rule.** Sort the pieces by the kind of work they involve.

- Planning and judgment tend to warrant a bigger model.
- Execution, once a plan exists, is often mechanical enough for Haiku.
- Some execution is deterministic and needs no model.

**Design from the guide.** Five Haiku subagents, meaning helper agents with one narrow job each, gather the facts:

1. Loss details
2. Policy and exclusions
3. Claim history
4. The fraud record
5. The payout

One Sonnet call then makes the decision. It reads the five sets of findings against a rule card, which is the underwriting manual condensed to the decision rules that a model without the document still needs in view, and it outputs a recommended action.

**Rationale.** Haiku handles fact gathering instead of adjudicating whole claims, and the judgment step is concentrated in a single call to the larger model.